The "Quick Probes" step of the Zoom plugin's Rivet SDK runbook, in the `anthropics/knowledge-work-plugins` repository, lists four checks for a `@zoom/rivet` integration:

- The client starts and binds to the expected port or ports.
- Webhook verification succeeds for subscribed events.
- One API call and one event callback complete successfully for each active module.
- The User OAuth install/callback flow works end-to-end, when applicable.